**Forcing the smaller skill scanning limits**

*Q: Our provider rejects anything over 200K tokens. Can I keep skill scanning in Claude Desktop on third-party (3P) on the small limits?*

Yes. In `inferenceModels`, set `supports1m` to `false` on every Claude Opus 5.5 and Claude Sonnet 5.5 entry. Skills then stay under the 100 KB and 400 KB limits, and plugins are scanned in parts under 400 KB.

Mind the timing for newer models: set the same value on each Claude Opus 5.6 and Claude Sonnet 5.6 entry before computers update to Claude Desktop 19.56994.0 or later. Users' sessions and the model picker behave as if the entry didn't set `supports1m`. If you use model discovery, list every model you offer in `inferenceModels` first.